Halfway through a chat, a library catalog assistant unlocks an interlibrary-loan tool by appending a message to the history. The developer then adds Claude Sonnet 5 to the routing pool and expects the same history to work there.

That appended message is a mid-conversation `role: "system"` message, and only models listed on Anthropic's Mid-conversation system messages page accept it. Claude Sonnet 5 is one example of a model that is not listed. The features that go with these messages, `tool_addition`, `tool_removal` and `clear_at`, are unavailable on unlisted models too.

Check each model in the route against that page before adding it. For an unlisted model, leave the system messages out of its Claude API requests only, and put the instructions and tools still in force in its top-level `system` and `tools`. The stored history keeps the messages.